A marketing-analytics startup plans to tear down self-hosted Claude Managed Agents on its Kubernetes cluster and install it again later against the same external PostgreSQL database. The uninstall won't touch that database, so the developer assumes that there's nothing to save.

The uninstall does delete the `cma-server` and `cma` namespaces with their Secrets, and those hold values needed to use the database again. Before starting, copy three things: the database password, the encryption key, and any earlier keys listed in `CMA_STORE__CREDENTIALS_ENCRYPTION_KEYS_RETIRING`. They are in the Secrets named `cma-server-db` and `cma-server-keys`.

Check the server values file as well. When it contains `earlierNames: true`, those two Secrets go by their earlier object names, and the developer has to look for them under those names instead.